**Q: We set `suggest_patches: later` on the Claude Security action. A colleague says that makes the report downloadable by anyone with read access to the repo. True?**

Your colleague is right, in the cases where the handoff happens. In the Claude Security GitHub Action, `suggest_patches: later` leaves the suggested fixes to a second job. Where a finding needs a new fix, the report travels from the first job to that second job as a workflow artifact.

That artifact is kept for one day, and anyone who can read the repository can download it. Bear in mind that a report handed to a second job can show a credential from your code, since masking is only a model's best effort. Setting `suggest_patches: false` leaves suggested fixes out altogether, and the default is `true`.